The `tools` field of `anthropic.beta.messages.toolRunner()` can be filled from a Model Context Protocol (MCP) server in place of hand-written tool definitions. Two things are passed along: what `listTools()` returned, and the connected MCP client that listed those tools. The beta function in the Anthropic TypeScript SDK that accepts both, in that order, is `mcpTools`.

```typescript
import { mcpTools } from "@anthropic-ai/sdk/helpers/beta/mcp";

const { tools } = await mcpClient.listTools();
const finalMessage = await anthropic.beta.messages.toolRunner({
  model: "claude-opus-5-6",
  max_tokens: 1024,
  messages: [{ role: "user", content: "Use the available tools" }],
  tools: mcpTools(tools, mcpClient)
});
```